**Q: My understanding is that Claude for Manufacturing only recommends a supplier and the buyer has to make the actual pick. Is that correct?**

Yes. In the `supplier-quote-request` skill, the skill recommends and the buyer selects. A supplier selection is recorded only when three conditions are met. The buyer has to state the choice after the comparison of bids was on screen, the supplier named has to be one on that comparison, and the buyer has to give a name to record the selection under. A recommendation from the skill does not become a selection until the buyer does those things.